Encrypting a file is one way a person can make its Microsoft Purview label impossible for Anthropic to read, and the file then slips by any label rule that allows that outcome. Closing the gap in Claude Enterprise Inference hooks (beta file checks) has side effects: the AI security server also turns away damaged files, old Office files that have no label, and encrypted newer Office files or password- or key-protected PDFs without a readable label. The file frame reports a label-capable file with no successful read as `unreadable` in `sensitivity_labels.type`.